# Matching the complaint to the Claude Code feature

Several Claude Code CLI features change what you see of a conversation, and each answers a different complaint.

*"I don't know what is taking up room."* Run `/context`. It shows what is currently consuming the context window, and you stay in the session.

*"The history is too long, but I'm still on this task."* Run `/compact`, which replaces the history with a summary. Instructions after the command are optional and focus the summary on what you specify.

*"I want to test another idea and keep my current progress."* Branch the session with `/branch`. Branching copies the conversation so far, switches you into the copy, and leaves the original intact, so the first path remains available.

*"I want to go back to an earlier point in this same session."* That is the job of checkpointing, which handles rewinding within a single session.

*"Old sessions clutter my list."* Archive them in the session picker, the interactive list that `/resume` opens. Highlight a session and press `Ctrl+E` to hide it. The option exists only when the picker's keyboard hints show `ctrl+e`. Reversing it takes two keys: `Ctrl+S` reveals archived sessions, and `Ctrl+E` on the highlighted one brings it back. An archived transcript is still deleted under the retention sweep rules.

The features act on different things. `/context` and `/compact` concern the context window of the session you are in, branching produces a second session with its own ID, and archiving changes whether a session is shown in the picker.